The first login is the point at which people receive access to MCP connectors in Claude, and the access arrives automatically, when their admins have provisioned those connectors through the organization's identity provider. This behavior belongs to enterprise-managed authorization for connectors, the Claude feature that centralizes connector authorization.